Reviewers can see a proposed change to a Claude Managed Agents scheduled deployment in a pull request before it reaches the Claude API, provided the deployment is declared as a file in the repository. A pull request job prints the plan, and a job on the default branch applies it after merge:

```bash
ant apply --dry-run .   # on pull requests
ant apply --yes .       # on the default branch after merge
```

The command behind this workflow is `ant apply`, available from `ant` CLI version 1.30.0, which keeps deployments in sync with their files. Naming the directory matters: a bare `ant apply --yes` skips a newly added deployment file, because it reconciles only files that the `claude-lock.json` lockfile already tracks.